A solo developer's recipe chatbot, written in Ruby, sends Claude the same long instructions with every request. He has been deciding by hand which pieces to mark for reuse, and he would prefer to set this once for the whole request. He also wonders whether the hour-long lifetime he read about is still experimental.

The feature that fits is top-level cache control, also called automatic caching. The Anthropic Ruby SDK (anthropic-sdk-ruby) added it in version 1.23.0, released on 2026-02-19.

The 1 hour TTL (time to live) for cache control is older and not experimental: version 1.7.0 made it generally available on 2025-08-13. Releases from 1.7.0 through 1.22.0 therefore have the 1 hour TTL without automatic caching, and he needs 1.23.0 or later for both.